**Q: I scored my project's assumptions and a few came out as 4s and 5s. What does Anthropic's Bio-Research plugin suggest I do about them?**

The Risk Assessment and Assumption Analysis skill, which is Skill 2 of the plugin's scientific-problem-selection skill, offers five mitigation strategies for assumptions at level 4 (unlikely, 10-40% confidence) or level 5 (very unlikely, under 10%):

1. Move high-risk tests earlier, with a quicker, cruder test.
2. Test multiple candidates in parallel.
3. Reframe the question so that it rests on fewer critical assumptions while maintaining impact.
4. Change to a biological system with similar scientific value but lower technical risk.
5. Add a complementary approach that de-risks the main assumption.

The skill directs Claude to help you develop mitigation strategies for each high-risk assumption.